**Q: Which keys do I actually need to get around in `claude-security --tui`?**

These cover most navigation in the Claude Security plugin's full-screen view:

- `↑` `↓` or `k` `j` choose a finding or scroll.
- `Enter` opens the chosen finding, after the scan ends.
- `Tab` shows the next panel, and `Shift+Tab` shows the previous one on Linux only.
- `l` shows the narration, a log of what the scan does.
- `m` shows only the map.
- `?` shows the keys and the map legend.
- `Ctrl+L` draws the screen again.

On Linux only, `Ctrl+Z` takes you to the shell. The scan can pause while you are there, until you type `fg`.